**A commit message with no tool calls**

A coding agent on Claude Sonnet 5.5 has finished its edits, and the application now wants a written commit message and no further tool activity. Emptying the tool list looks like the obvious move, but Claude Sonnet 5.5 has preserved thinking: the thinking Claude produced earlier becomes invalid if tools are removed from `tools`. The application resends that array as it was and adds one parameter to this Claude API request:

```json
"tool_choice": {"type": "none"}
```